Organizations running Claude Desktop on third-party (3P) received an AWS option and a Google Cloud option for model inference on December 10, 2026, the date of Anthropic's changelog announcement. In a 3P setup, the organization picks and configures the provider that handles inference. The two additions to that choice are named Claude Platform on AWS and Claude Models on Google Cloud (Anthropic managed).